**We're standardizing on Claude's 5-series models. Which of them can use Agent Skills? Is Haiku in there?**

Haiku is included, as `claude-haiku-5-5`. These are the 5-series models that support Agent Skills, Claude's reusable packages of instructions, metadata and optional resources:

- Fable: `claude-fable-5-2`, `claude-fable-5-1`, `claude-fable-5`
- Mythos: `claude-mythos-5-2`, `claude-mythos-5-1`, `claude-mythos-5`
- Opus: `claude-opus-5-6`, `claude-opus-5-5`, `claude-opus-5`
- Sonnet: `claude-sonnet-5-6`, `claude-sonnet-5-5`, `claude-sonnet-5`
- Haiku: `claude-haiku-5-5`

That makes thirteen model IDs across five families. One more model without a version number in its ID, `claude-mythos-preview`, supports Agent Skills too. Fable, Mythos, Opus and Sonnet each have three supported 5-series versions, while Haiku has one.